Claude Platform on AWS doesn't dependably report enforcement actions, meaning Anthropic's restrictions and bans, in a user profile's enforcement fields. A profile there can show an open action. It can also show `enforcement_status` as `unrestricted` with an empty `enforcement_actions` list while an action is in fact open. Don't rely on these two fields to tell you about actions on that platform.